An October 2026 knowledge cutoff combined with always-on adaptive thinking is available at two price points: $4 input / $20 output per million tokens for Claude Opus 5.6, and $2 / $10 for Claude Sonnet 5.6. Prices from $0.10 / $0.50, adaptive thinking and a June 2026 cutoff describe Claude Haiku 5.5. The three match on a 1M context and 128K max output, and their effort parameter defaults to `medium` on the Claude API, unlike the `high` default of Claude Mythos 5.